Sofia wrote a Claude Code mod that reroutes her subagents' requests to another model. It works on her laptop, but on a colleague's machine the requests fail with a model error.

Her approach is right. A `turn.step` hook, a JavaScript async generator that runs when Claude Code is about to send a request to the model, redirects the request by passing `next` the event with `model` changed:

```javascript
on('turn.step', async function* ($, e, next) {
  if (!e.agentId) return yield* next(e)
  return yield* next({ ...e, model: 'haiku' })
})
```

The thing to check is the version. `haiku` is an alias, a short name rather than a full model id, and before Claude Code v2.1.309 an alias went out as written. The colleague can update to v2.1.309 or later, or Sofia can put a full model id in `model`.